When scheduling reviewer work in Enterprise Frontier Safeguards (beta), keep the 7 calendar days for responding to a Safety Case as the fixed limit. Anthropic may later send a Safety Notice (a request to respond, a warning or a question) that names a time for your answer, or that names none:

```json
"respond_by": null
```

A time given there is not an extension of the 7 days. Code that reads notices should accept both a timestamp and `null` in this field, `respond_by`.